**I added a connector with `claude mcp add --web`, so `claude mcp remove` undoes it, right?**

No. Claude Code's `claude mcp remove` can't remove a claude.ai connector. A connector is an MCP (Model Context Protocol) server stored on your claude.ai account, and `--web` puts it there without touching your Claude Code configuration.

Which step to take depends on your goal. To delete the connector from your account, open claude.ai/customize/connectors and remove it on that page. If all you want is for Claude Code to stop using it, disable the claude.ai connector in Claude Code instead of removing it from the account.